**Inkbox: a communication identity for an AI assistant**

Inkbox is a plugin listed in the Claude marketplace at claude.com/marketplace/plugins/inkbox, under the tagline "Email, SMS, iMessage, and WhatsApp for AI agents." Its central idea is the communication identity. According to the listing, Inkbox gives an AI assistant an identity of its own, made up of an email address, a phone number, SMS and iMessage. Humans can reach the assistant through that identity, and so can other agents.

The listing describes what the assistant does once it has these channels. It reads and sends email from its own inbox and keeps its threads organized. It handles its own text and iMessage conversations. It can also review call history and transcripts.

The identity is also the boundary of the connector's work. A user chooses a single identity at the moment of connecting, and everything that Inkbox does runs against that one choice. Every action is scoped to that identity's own data, so the inbox that the assistant reads, the text conversations that it handles and the call records that it reviews all belong to the identity selected at connection.

The identity therefore plays two parts in Inkbox. It is how people and agents reach the assistant, through an address and a number, and it is the scope within which each of the assistant's actions takes place.